**Extra identity checks and passkeys in the compliance activity feed**

Step-up authentication is an additional identity check by which a user confirms a sensitive action. The Claude Compliance API logs the outcome of this check in its activity feed at `GET /v1/compliance/activities`: passing it gives `step_up_authentication_succeeded`, and failing it gives `step_up_authentication_failed`. A user can enroll a passkey for confirming these actions, which is logged as `step_up_credential_enrolled`. Removal of that passkey from the user's account is logged as `step_up_credential_revoked`.

```
GET /v1/compliance/activities?activity_types[]=step_up_credential_enrolled&activity_types[]=step_up_credential_revoked
```